Twenty percent of US startups with unicorn status are served by a single insurance platform, according to a customer case study published by Anthropic. That platform is Newfront, a North American company in the insurance industry. To take tedious insurance work off people's hands and to offer immediate support, Newfront relies on Claude, which it accesses through the Claude Platform.